Can a long conversation be compacted when the client has no helper to run the summarization? For Claude, it can, provided that Anthropic's servers do the job. This is the situation of the CLI, which includes no `tool_runner` helper, and of the Rust SDK, which has no tool runner at all. Neither one supports the client-side `compaction_control` option. The feature that suits both, since it asks for no SDK-side integration, is server-side compaction.